**Optional integrations and missing packages**

Users who never touch an optional integration should not receive its dependency. Where an optional package can be absent while the program runs, a user who reaches code that needs it gets an error saying which package to install. More broadly, adding any runtime dependency to a client library is to be avoided except when absolutely necessary. Anthropic sets these expectations among the language-independent design rules in the CLAUDE.md file of its anthropic-sdk-rust repository.